**Onboarding note for a new teammate: our coding helper on Agent Platform (Python)**

Welcome. Our coding helper calls Claude through Claude Models on Google Cloud (Google managed) with the Anthropic Python SDK. The client setup is short:

```python
from anthropic import AnthropicVertex

client = AnthropicVertex(project_id="MY_PROJECT_ID", region="us")
MODEL = "claude-sonnet-5-6"
```

The value `"us"` selects the US multi-region endpoint, which sends requests to any United States region. Changing it to `"eu"` selects the European Union one.

`MODEL` holds the Agent Platform ID for Claude Sonnet 5.6. When you compare models, the other Sonnet IDs we test are `claude-sonnet-5-5`, `claude-sonnet-5` and `claude-sonnet-4-6`, for Sonnet 5.5, 5 and 4.6. Type the Haiku IDs carefully. Claude Haiku 5.5 is plain `claude-haiku-5-5`, while Claude Haiku 4.5 needs its date: `claude-haiku-4-5@20251001`.

The helper relies on tool use. We currently use the Bash tool, the text editor tool and the memory tool, all of which this offering supports. The web search tool, the browser use tool and the computer use tool are supported as well, should a ticket call for them.

Beyond tools, you can build on the Messages API with prompt caching, thinking, citations and structured outputs. Check with the team before adding Resumable Messages, since it is in beta here. Fast mode is available only on supported models, so verify the model first.